A faulty key policy shows up at attachment time on Claude Platform on AWS: the request that attaches a customer-managed encryption key (CMEK) to a Workspace returns an error. The reason is that this platform checks the key against the Workspace as part of attaching it. The Workspace field through which the key is attached is `external_key_id`, which the Claude API's beta Create Workspace endpoint accepts in the request body and includes in the `BetaWorkspace` response.